Claude Mythos Preview has a minimum cacheable prompt length of 2,048 tokens, meaning that prompt caching stores nothing for a shorter prompt. The numbered Mythos models differ: Claude Mythos 5.2, Claude Mythos 5.1 and Claude Mythos 5 cache from 512 tokens. Claude Fable 5.2, Claude Fable 5.1 and Claude Fable 5 also cache from 512 tokens. These minimums apply wherever the model is available on the Claude API, Claude Platform on AWS, Claude Models on Google Cloud (Google managed) and Claude in Microsoft Foundry.